**We can launch Anthropic Sandbox Runtime as root or as a regular user on our Linux hosts. My instinct says the regular user is the better pick. Does the project agree?**

Yes. The README of Anthropic Sandbox Runtime (`srt`) says to prefer a non-root caller where there is the choice. A non-root caller's command holds no capabilities at all. Under the seccomp isolation layer, a root caller's command still holds a full capability set inside the helper's nested user namespace, which is identity-mapped to the caller's uid 0. The filesystem policy there is held by the helper's namespaces filter, a seccomp filter that refuses calls such as `mount` and `pivot_root`, rather than by the command's capabilities.